**Two questions to ask before lifting a budget pause**

First, has the session used any model that lacks a list price? If so, a higher amount won't restart anything, and the budget has to be taken off. Second, did an interrupt (`user.interrupt`) pause the runs as well? Such runs don't resume from a budget change alone. When both answers are no, either raising or removing the session budget brings back the paused workflow runs, the background executions of agent-written programs in Claude Managed Agents (beta).